Keiko maintains a recipe site whose files sit at the top level of a bucket, and her team usually reaches them through an access point alias. She wants an agent to browse them and is unsure what address to supply. For an `s3_mount` resource, which mounts an S3 folder into a session's sandbox in Claude Managed Agents on Amazon Bedrock (beta API), `s3_uri` has the form `s3://bucket/folder/` and needs one or more folder names. The bare bucket does not fit that form, so she moves the files into a folder and sends `s3://recipe-site/recipes/`.

The URI can be up to 1024 characters, counted after any `{session_id}` template variable is filled in with the session's ID. For both `s3_mount` and `s3_object` (single copied file) resources, the bucket must be a general purpose bucket, given by its name and not by an access point alias.